Asked by his manager to get the company's locally run Claude tools included under its agreement with Anthropic, an operations lead wants to know whom to contact and who has to act. The company has a HIPAA-ready Claude Enterprise plan.

HIPAA coverage for local Claude Code and Claude Cowork brings those tools, when they run on a member's own computer, under Anthropic's business associate agreement (BAA). Anthropic offers it on request to organizations that have an Anthropic account team.

The process has two steps. First, the organization asks its account team to make the HIPAA configuration available. Second, the organization's Primary Owner applies the configuration. The operations lead's job is therefore to get the request to the account team and then bring in the Primary Owner. He should tell both sides that the configuration applies to the whole organization and that the Primary Owner can't remove it.